**What a `signature` holds**

A `signature` accompanies each `thinking` block produced by a Claude model with preserved thinking, such as Claude Fable 5.1 or Sonnet 5.5. It records two things: the model that wrote the block and the conversation the block came from. On the Claude API, that conversation has three parts:

- the top-level `system` prompt,
- the set of `tools`,
- every message that precedes the block.

The record therefore reaches beyond the message list to the instructions and tool definitions that were in place when the reasoning was generated.